**Q: If I ask Claude for a second fake test case on the same prompt template, won't I just get the first one again? Or something totally unrelated?**

Neither happened in the example from the Claude Cookbook recipe "Generate synthetic test data for your prompt template" (August 2024). That Python notebook, which sets the model to `claude-sonnet-5-5`, generated another test case for the same customer support template. A test case here is a set of values for the template's placeholders, DOCUMENTS and QUESTION. The new one was still about Acme Corporation, the company the template's chatbot serves, but both values had changed: the customer asked a different question, and the knowledge base of policies was different too.